The `model` value in Messages API code changes as shown in these Python lines when migrating to Claude Mythos 5.2 or Claude Fable 5.2:

```python
model = "claude-mythos-5-1"  # Before
model = "claude-mythos-5-2"  # After

model = "claude-opus-5-5"  # Before
model = "claude-fable-5-2"  # After
```

Code on Claude Opus 5.6 replaces `claude-opus-5-6` with `claude-fable-5-2` in the same way. Claude Mythos 5.2 is limited to organizations verified through Anthropic's verification programs. The differences between Claude Opus 5.5 and Claude Fable 5.2 matter for main traffic and equally for a fallback path.